"Everything is encrypted, so nothing is retained, right?" A new hire on a podcast-transcription team asks this while drawing the architecture diagram for a workspace that summarizes episodes with Claude. The workspace uses Anthropic-managed storage.

The diagram shouldn't say that. On Anthropic-managed storage, Anthropic stores encrypted copies of the workspace's prompts and responses. Encrypted copies are still stored copies, and for that reason such a workspace isn't on Enterprise Frontier Safeguards (EFS).

EFS, which is in beta, is Zero Data Retention (ZDR) for eligible organizations using Claude's most capable models. Under EFS, Anthropic doesn't retain prompts and responses, and Sealed Safety Data goes to storage the customer owns. The accurate label for the podcast workspace is "Anthropic-managed storage, encrypted copies held by Anthropic." It can be labeled EFS only once it is set up with customer-owned storage and review of Safety Cases by the organization's own people.